An unchanged invoice is no evidence of unchanged output. When a developer shortens the wait in a Claude API application without paying more, the effect on answers is still an open question that only the project's quality eval can settle. Before that eval has run, nobody can assume the edit is harmless or that responses stay the same. For this reason the claude-api skill's `/claude-api latency-optimize` workflow limits its wording "adds no cost" to dollars.